# How memory store failures surface in a self-hosted Managed Agents sandbox

In Claude Managed Agents, an environment created with `config.type: "self_hosted"` keeps the agent loop on Anthropic's side while a worker process on your infrastructure executes tools. When a session has memory stores attached, the SDK worker (`EnvironmentWorker`, in Python, TypeScript or Go) downloads each store to `/mnt/memory/<store-name>/` and syncs it on an interval.

Two parts of that job can fail: the initial mount and the background sync. Both kinds of failure go to the worker's log, and neither is reported to the session. An application that watches only session events will therefore not see the cause, and diagnosis has to start with the worker's output.

The mount case has a recognizable effect on the session. A worker takes a unit of work, called a work item, from Anthropic's queue; this is the claim. If a store cannot be mounted at claim time, the worker fails the work item. The session emits no error event and sits `idle` with the stop reason `requires_action`.

Consider a host where the worker runs as a user who may not create directories under `/mnt/memory`. The log shows `cannot create the memory store's folder` along with `the worker host must make this mount path writable`. The remedy is to create the directory and give it to the worker's user:

```bash
mkdir -p /mnt/memory && chown <worker-user> /mnt/memory
```

With the host repaired, send `user.interrupt` to the session. The work goes back on the queue, and the next claim attempts the mount again.